When a file finishes arriving in the middle of an unrelated call, say a `screenshot`, that call's result carries the news. The report for the Claude API's browser use tool (`browser_toolset_20260801`) needs `download_id` and `url` and may add `size_bytes`. A `path` is appropriate only where the bash tool, `file_upload` or another tool in the same environment can read the saved file; otherwise leave it out, and the download is known solely by its `download_id`. The `state_changes` entry for all this has the type `download_completed`.